**Q: If receivables and inventory grow faster than payables, that helps cash flow in a DCF, right? And how does Anthropic's initiating-coverage skill treat CapEx?**

It works the other way. The skill's valuation reference, in the equity-research plugin of Anthropic's financial-services repository, says an increase in net working capital (NWC) is a use of cash. It defines NWC as (Accounts Receivable + Inventory) - Accounts Payable, modeled as a % of revenue or in days (DSO, DIO and DPO, meaning days of sales outstanding, inventory outstanding and payables outstanding).

Capital expenditures (CapEx) come in two kinds. Maintenance CapEx is required to maintain current operations and is typically 2-4% of revenue, while growth CapEx is required for expansion. The reference also says to consider industry benchmarks and company guidance.